A toy manufacturer's North American and European app teams each have their own Anthropic organization, grouped under one corporate parent. The European team connects its own encryption key, and the North American lead crosses "log of Anthropic staff views" off his list too.

That item should stay open. Attaching a customer-managed encryption key (CMEK) can turn on Access Transparency, which writes `anthropic_access` events to the Compliance API Activity Feed, but the effect doesn't leave the organization where the key was attached. Other organizations under the same parent organization get nothing from it. On Claude Platform the reach is narrower still: just the workspace that received the key.

If the North American team wants these records across its organization, it contacts its Anthropic account representative, and Anthropic reviews eligibility before enabling the capability.